**Tracking live background tasks without pairing events**

One way to follow background activity in the Claude Agent SDK for TypeScript is to pair `task_started` edges with `task_notification` edges. Release 0.3.203 offered an alternative that treats the activity as a level: whenever membership changes, the complete set of live background tasks is delivered. The system message that carries this set is `background_tasks_changed`.